**Investigating an idea without touching the code**

Ricardo has inherited a billing service and has an idea for restructuring how invoices are generated. He wants Claude Code to study whether his approach fits the existing code, but he isn't ready for any source file to be modified.

Plan Mode in Claude Code does this kind of research. It takes his prompt, then reads files and runs shell commands to analyze the codebase and look into the implementation he suggested. His source files are not edited during this work. Ricardo should be aware that Plan Mode is not limited to reading: shell commands do run as part of the analysis. To use it, he presses Shift + Tab until the status bar shows plan mode on, then describes the restructuring he has in mind.